**Is a Claude tool in Ruby one class or two? I can't tell where the argument types go versus the logic.**

Two. The Anthropic Ruby SDK puts the input schema (the description of the tool's arguments) in a subclass of `Anthropic::BaseModel`. The tool itself subclasses `Anthropic::BaseTool`, points at that schema with `input_schema`, and does its work in `call`:

```ruby
class CalculatorInput < Anthropic::BaseModel
  required :lhs, Float
  required :rhs, Float
  required :operator, Anthropic::InputSchema::EnumOf[:+, :-, :*, :/]
end

class Calculator < Anthropic::BaseTool
  input_schema CalculatorInput

  def call(expr)
    case expr.operator
    when :+ then expr.lhs + expr.rhs
    when :- then expr.lhs - expr.rhs
    when :* then expr.lhs * expr.rhs
    when :/ then expr.lhs / expr.rhs
    else raise ArgumentError, "Unsupported operator: #{expr.operator}"
    end
  end
end
```

Each `required` line declares a field and its type, with `EnumOf` listing the allowed values. Inside `call`, fields are read as methods, such as `expr.lhs`.